**`tool_choice` changes, `tools` stays**

`tool_choice` is not part of the prefix that the Claude API compares when it checks a replayed `thinking` block, so changing it is safe for preserved thinking. Setting it as follows switches tool use off partway through a conversation:

```json
"tool_choice": {"type": "none"}
```

Continue sending the `tools` array alongside it. Removing `tools` is never the way to disable tool use in a conversation that replays thinking.